**The 300-second cap on waiting in the Claude computer toolset**

Three hundred seconds, or five minutes, is the longest pause that the Claude Messages API's computer toolset accepts in a waiting call. The length is given in seconds through a number field named `duration`. That field belongs to `ComputerWaitInput`, the input of the `wait` action, and is declared like this:

```
duration: number
maximum: 300
```